Tenants use a building-maintenance assistant to book repairs. A support colleague flags three conversations as stuck: one brand new and empty, one where the agent asked which day suits, and one where it wants approval before using its booking tool. All three show the same status.

Nothing is broken. In Claude Managed Agents (beta), `idle` means that the agent is waiting for input, and input covers both user messages and tool confirmations. It is also where a session begins when it was created without `initial_events`. The empty conversation needs its first piece of work, the second needs the tenant's reply, and the third needs the confirmation. A session shows `running` while the agent is actively executing. The support view is clearer if it labels `idle` as "waiting for input" and `running` as "working".